Cafés order pastries through a wholesale bakery's chat assistant, written in Python against Claude on Amazon Bedrock (`bedrock-runtime`). The developer installed the SDK by pasting the commands from the Bedrock SDK install instructions. He now finds that requests aren't being credited to individual cafés.

The installed version is the thing to check. Those commands might have given him an earlier SDK version, and an earlier version leaves a request unattributed unless he adds the user profile ID, which identifies the end customer, to the request body himself. In Python the option is `extra_body`:

```python
extra_body={"user_profile_id": "uprof_011CZkZCu8hGbp5mYRQgUmz9"}
```

The rest of the body stays unchanged. The latest `AnthropicBedrock` client takes `user_profile_id` directly, but he should check which models need an earlier SDK version before upgrading. The ID stays out of Claude Opus 4.1 requests, where it can cause a `400`, and out of batch inference jobs.